**Just accepted the standard BAA in the Claude Console. Is HIPAA readiness live this second? And what exactly did I commit us to?**

Not necessarily yet. HIPAA readiness controls can take up to an hour to apply after you accept the agreement.

As for the commitment, the Console flow has you download the Business Associate Agreement (BAA) and the HIPAA Implementation Guide, with each step becoming available only after you download the prior document. You then accept the agreement as an authorized legal representative of your organization. The enablement is bound to the exact BAA version you downloaded. It is also permanent, which means that an administrator can't disable HIPAA readiness for this organization later.